# Side by side: `discovery`, `explicit_url` and `inline` for a Claude API federation issuer

Before Anthropic trusts a workload's JWT under Workload Identity Federation, it needs the public keys that verify the signature. Those keys are published as a JWKS (a key set), and each federation issuer (`fdis_...`) says how Anthropic obtains them. A federation issuer is the registration that tells Anthropic that JWTs signed by a given OpenID Connect provider may assert workload identity for the organization.

| | `discovery` | `explicit_url` | `inline` |
|---|---|---|---|
| Default | Yes | No | No |
| How the keys arrive | Through `/.well-known/openid-configuration` at the issuer URL | From a JWKS endpoint you point to directly | You upload the key set |
| Fits | Any provider serving that document | A provider whose JWKS endpoint you specify | An issuer unreachable from the public internet, such as a private Kubernetes cluster |
| `issuer_url` may use an internal hostname | No | Yes, it is compared as a string | Yes, it is compared as a string |

**The rule for fetched URLs.** Whenever Anthropic fetches an issuer or JWKS URL, that URL must be `https`, on port 443, with a public DNS hostname resolving to public IP addresses. An IP literal is not accepted. In `explicit_url` mode the JWKS endpoint is fetched and has to comply, even though the issuer URL beside it can be internal.

**The rule that holds in every column.** The issuer URL is the exact `iss` claim value in the provider's JWTs, for example `https://oidc.eks.us-west-2.amazonaws.com/id/EXAMPLE` for an EKS cluster or `https://token.actions.githubusercontent.com` for GitHub Actions.

The mode is configured per issuer, and organizations typically register one issuer per environment. A production EKS cluster, a staging cluster, and GitHub Actions are three issuers, each with its own JWKS source.